# Briefing: identity, versions and history of a memory in the Anthropic Terraform provider

A memory is a text document kept at a path in a memory store, and the `anthropic_beta_bedrock_memory` data source of the public-beta Anthropic Terraform provider exposes several attributes that describe which memory it is, which version is current and when it changed.

**Which memory is it?** Memory IDs look like `mem_...`. The optional `memory_id` argument, a String, selects the memory to retrieve, and the read-only `id` attribute reports that ID. The ID survives a change of path, and it is the value to pass when retrieving, updating or deleting the memory.

**Which version is current?** A memory's current content lives in a memory version, whose ID looks like `memver_...`. The data source reports that ID in `memory_version_id`. Nothing on a memory version flags it as the newest, so the way to recognize the current one is to check version IDs against this attribute.

**When was it created and changed?** Two read-only timestamps in RFC 3339 format answer this. `created_at` records when the memory was created, and `updated_at` records when it was last changed.

**Who made the last change?** The answer is found on the memory version. Take the ID in `memory_version_id`, go to the version it references, and read `created_by` there.